**Am I right that Lex began with interface work and turned to generative AI afterward?**

Yes. Anthropic's case study on Lex, the writing platform that uses Claude, says the team initially concentrated on improving the user interface for writers. One pain point it addressed was cumbersome track changes. The team soon realized that generative AI had the potential to enhance the writing process itself, and the case study names three benefits it saw: instant feedback, idea generation and personalized learning. Lex then experimented with various large language models and chose Claude as its primary one.